**Capping fetched text per call**

The amount of fetched text that enters an agent's context can be capped, in tokens, separately for every call of the web_fetch tool. Binary content, PDFs for example, falls outside the cap. For a Managed Agents agent declared with the `anthropic_beta_agent` resource of the Anthropic Terraform provider, the cap is the Number attribute `max_content_tokens` on the `web_fetch` entry of `tools.agent_toolset_20260401.configs`, shown here with an arbitrary value.

```terraform
tools = [{
  agent_toolset_20260401 = {
    configs = [{
      web_fetch = { enabled = true, max_content_tokens = 5000 }
    }]
  }
}]
```